**Q: I figured model calls made from a Claude Code mod were invisible to cost tracking. My `/cost` total went up after updating, though. Are they counted?**

They are counted as of Claude Code 2.1.325 (November 13, 2026). That release changed four places to include a mod's `$.model.complete` and `$.model.classify` calls:

- the `/cost` command
- `$.session.usage()`
- the `--max-budget-usd` flag
- the cost and token metrics

If you run a mod that makes those calls, a higher figure in `/cost` can come from them being included. Keep in mind that they also count against a budget set with `--max-budget-usd`.